**Trusting a folder in Claude Code when no dialog appears**

Some project configuration loads only once that precise folder is trusted, yet `claude -p` and SDK sessions show no trust dialog. You can record the trust yourself by editing `~/.claude.json`. First work out the path: inside a git repository it's the repository root, and elsewhere it's the folder's own path. Then give the entry for that path under `projects` the value `true` for this key:

```
projects["<path>"].hasTrustDialogAccepted
```